**"No mode subsumes another" in MCP Events**

"No mode subsumes another" is the position SEP-3415 (created 2026-10-05, Final) takes on the three delivery modes of the Model Context Protocol (MCP) Events extension: poll, push and webhook. Each mode has a deployment it does not suit. A serverless server cannot push, since push relies on a held connection. A client behind NAT cannot receive webhooks, since it has no public endpoint. A client that is sensitive to battery use or cost should not poll.